**Q: Does an MCP server hold the elicitation open until the user finishes paying or logging in on the external page?**

It does not block. In MCP proposal SEP-1036 (created 2025-07-22), URL mode elicitation, where the server directs the user to an external URL for a sensitive interaction, is asynchronous or "disconnected" by design. The interactions it enables are inherently asynchronous: a payment flow or an external authorization can take minutes or more, and some never complete at all because the end-user abandons them. For that reason the server does not wait on the elicitation to complete. This reflects the design as accepted in SEP-1036, which has Final status and omits later protocol changes; the current MCP specification and its changelog are authoritative.